After a year of maintaining an agent that operates a desktop dispatch program, a taxi cooperative's engineer starts a second one for airport-permit websites. She asks whether her hardening checklist must be rewritten from scratch.

Most of it transfers. The old agent uses the computer use tool, and the new one uses the browser use tool (`browser_toolset_20260801`), where her own executor code runs Claude's calls in a browser. The general agent limitations carry over from computer use: latency, vision accuracy and prompt-injection risk. Prompt injection deserves attention, since everything a live page supplies is untrusted input and Claude's actions can have real effects. Anthropic's computer use guidance also applies to browser executors. That covers optimizing model performance with prompting, managing screenshot history, and the implementation best practices of action delays, action validation and logging.